The alert rule for `prefix_binding_mismatch` is per conversation: fire when the first entry appears and disregard the total. Such entries arise on Claude API models with preserved thinking, including Claude Fable 5.2 and Sonnet 5.5+, when a thinking block does not match the conversation sent with it. A count misleads because a single edit invalidates every later thinking block, and the same stale block fails again on each subsequent request that replays it. The first entry shows that the conversation broke and at which turn.